Product counsel at a software company finds an awkward clause. Company policy says a person must review AI results for certain uses, but the vendor's contract declares the AI's outputs final. She wonders whose job it is to put a person back in the process.

Anthropic's `ai-governance-legal` plugin, in the `anthropics/claude-for-legal` repository, addresses this in its `/vendor-ai-review` skill. The skill names it as a common conflict in the AI policy consistency check, the step where Claude compares vendor terms with the company's AI policy commitments: policy requires human review for certain use cases, while the vendor's terms say AI outputs are final.

The skill's resolution points inward: "Workflow needs to impose the human step, not the vendor terms." Her company's own process has to add the human review for those use cases. Claude still flags the mismatch in its report.